**How to Start a FHIR API with the fhir-developer Skill**

These steps follow the fhir-developer skill in Anthropic's Claude for Healthcare plugin. The plugin is experimental, is provided for evaluation against test or sandbox systems, and is not validated for clinical use.

**1. Scaffold the project.** Run the quick start script:

```bash
python scripts/setup_fhir_project.py my_fhir_api
```

It produces a FastAPI project containing Pydantic v2 models, helpers for OperationOutcome (the FHIR resource used for error responses), and create, read, update and delete endpoints for Patient.

**2. Cover search, metadata and Bundles.** A search takes the form `GET /[ResourceType]?param=value` and answers with a Bundle whose `type` is `"searchset"`. `GET /metadata` serves the CapabilityStatement, and `POST /` accepts a Bundle transaction or batch.

**3. Check headers and metadata.** The skill's implementation checklist asks for `Content-Type: application/fhir+json` on every response and for `meta.versionId` and `meta.lastUpdated` on resources. A create should return 201 Created with a `Location` header such as `/Patient/{id}`. The `ETag` header should be written as `W/"{versionId}"`.

**4. Open the reference file that fits the next job.**

- For complete JSON resource structures, read `references/resource-examples.md`.
- For SMART on FHIR authorization, `references/smart-auth.md` covers OAuth flows, v1 and v2 scope syntax, backend services and scope enforcement.
- For paging through search results, `references/pagination.md` explains the `_count` and `_offset` parameters and link relations.
- For `POST /`, `references/bundles.md` treats transaction versus batch semantics, atomicity and processing order.